Interview transcripts are full of quoted speech. A podcast show-notes generator has Claude Opus 5.6 save them with a `write_file` tool, and its developer assumes bad arguments would always throw an exception. He uses the Claude API's Python SDK with `"eager_input_streaming": True`, so inputs stream as they are generated.

That assumption does not hold. Under eager streaming the server skips input validation, and the SDK's tolerant parser can return a silently truncated or mistyped input, for example at an unescaped inner quote. Only JSON it cannot parse at all raises `ValueError`. Each `block.input` therefore needs validating before the tool runs:

```python
for block in tool_uses:
    args = block.input
    valid = (isinstance(args, dict)
             and isinstance(args.get("path"), str)
             and isinstance(args.get("contents"), str))
```

The check confirms that the input is a `dict` and that each required field is a `str`. It says nothing about whether `path` is safe, which needs its own check.